Attaching a file to a Claude Code prompt in Claude Desktop starts from the same place as reaching skills, plugins, or connectors. All four are grouped behind one control in the Code tab, located beside the box where you type your request, and that control is the + button.